One hour after it is issued, an access token from Zoom's user authorization flow expires. To keep acting for that user, the app posts its most recent refresh token along with Basic client credentials:

```bash
POST https://zoom.us/oauth/token?grant_type=refresh_token&refresh_token={REFRESH_TOKEN}

Headers:
Authorization: Basic {Base64(ClientID:ClientSecret)}
```

Each request should carry the latest refresh token. An expired refresh token means sending the user back to the authorization URL to restart. These rules for the `refresh_token` grant come from the Zoom plugin's zoom-oauth skill in anthropics/knowledge-work-plugins.